**Do I lose tool inputs or the stop reason by streaming in C#?**

*I was told that streaming only gives you fragments, so an agent that uses tools has to concatenate tool input pieces and track why the reply ended. Is that so with Claude's C# SDK?*

No. The Claude API C# SDK builds the final `Message` from the stream, and that object includes the content, the tool inputs, the stop reason and the usage. Your code should not piece those together from deltas, the incremental fragments that arrive as events.

Fetch the built message with `await client.Messages.CreateStreaming(parameters).Aggregate()` if it is all you need. If the agent also handles events, iterate over `.CollectAsync(aggregator)` with a `MessageContentAggregator` and read `aggregator.Message()` after the loop. Choose one, because each pass over a stream sends a new request.